Someone connecting a connector to Claude may not yet have an account with the service behind it. When the connector is a Verified one, its developer can let the person create that account during the connection. The developer links the connector and tests sign-up at Settings > Connectors, inside the OAuth app in the Claude Console. This is part of Sign in with Claude, a beta feature.